**Phrases that call up the TRES settings skill**

Requests such as "set min sync date", "cost basis strategy", "disable platform", "enable platform", "update settings" or "get settings" all concern TRES Finance configuration. So do questions on sync boundaries, pricing, ERP, cost basis, commit strategy, balance diff and feature flags, or any read or write of an org or platform setting. In the TRES Finance plugin for Claude Code, these phrases and topics are the stated triggers and use cases of the skill named `tres-settings-management`.